After a brief outage, an on-call engineer finds that one answer never reached its ticket. The logs show that the notification came twice, and the second copy was skipped as already seen.

The Linear × Claude Managed Agents bridge quickstart in anthropics/claude-quickstarts warns about this pattern. Anthropic retries failed Managed Agents webhook deliveries with the same top-level `event.id`, which makes it the idempotency key for deduplication. An id should be marked handled only after handling has finished. If the first attempt threw, the retry must be processed, or the reply is lost.

Overlap needs care as well. When a duplicate arrives while the first attempt is still running, the bridge answers 503, not 204. Acknowledging it would mark the event delivered while the outcome is still unknown.